Monday's status poll at a genealogy-story platform returns `rejected` for an archive company that had been approved for no-retention service. The runbook says only "notify sales," and the on-call developer needs to know what to change.

On Claude Platform, a marked zero data retention (ZDR) customer's status lives in `programs.efs.status`, since ZDR shares its mark with Enterprise Frontier Safeguards (EFS). A value of `rejected` calls for three actions:

1. Stop ZDR by moving the customer's requests for models under the platform's ZDR terms to 30-day retention.
2. Remove the customer's mark.
3. Treat them as a customer without EFS: an unmarked user profile, with requests sent through the workspace without EFS.

Waiting for errors won't work, because the ZDR workspace might keep serving them. If Access Transparency is on for the non-EFS workspace or the organization, ask the Anthropic account team before sending those requests.